**tres-data-collection-commit**

`tres-data-collection-commit` is a skill in the TRES Finance Plugin for Claude Code that triggers on-chain data collection. TRES Finance calls such a collection a "Commit." The skill applies to wallets that have already been onboarded, and it is intended for requests such as collecting data, pulling balances or syncing wallets.